Bartosz builds a static site on Windows and runs Claude Code in auto mode with Git Bash. Before each build, Claude empties the output folder with this command:

```bash
cd out && rm -rf *
```

That step kept interrupting otherwise unattended runs, because Claude Code either asked him for permission or refused. He had started clearing the folder himself beforehand.

Updating removes the need. Claude Code 2.1.358, released December 24, 2026, improved auto mode on Windows for an `rm` in Git Bash whose target isn't written out, as with the `*` above. Auto mode was changed to check such a command instead of asking or refusing. The deletion still goes through that check; the release did not make it unconditional. Bartosz runs `claude --version` to confirm he is on 2.1.358 or later.